Every time Helen, a freelance event planner, opens a chat with an AI assistant, she spends the first few minutes explaining who the client is, what was agreed last week and what she promised to deliver. She is tired of repeating it.

TwinMind, an AI meeting memory app with a connector for Claude, is pitched at that complaint. Its Claude marketplace listing claims that, unlike reactive AI tools, TwinMind builds a persistent memory of a user's work conversations. According to the listing, this means Claude always has the context of what was said, decided and promised, and the user doesn't have to re-explain anything. That description is TwinMind's own claim. For Helen, the idea is that the history lives in TwinMind's record of her meetings, which Claude can reach through the connector.